**Q: We run our own internal search service. Can Claude in Excel and PowerPoint use that instead of its built-in web search?**

Yes, by pairing two configuration keys in the Claude for M365 add-ins. First, add the `web_search` slug to `disabled_features`. That removes the built-in web search and web fetch tools, whose queries are served by Anthropic's search provider. Second, attach your own search tool from a server inside your network through the `mcp_servers` key. With the built-in search disabled, the model uses the tool you provide, and search queries stay on infrastructure you control.

If you configure `mcp_servers` in the manifest URL, put it after `#` and never after `?`. The add-in ignores that key in the query string from October 19, 2026.